Turning off thinking, the Claude Messages API feature that returns an answer with no reasoning first on select models, is eligible for zero data retention, with restrictions that apply to Covered Models. It is also HIPAA eligible. The applicable endpoint is `/v1/messages` with the `thinking` parameter, where `thinking.type` is set to the value the model accepts, `"disabled"` or `"between_tools"`.